A student is tidying an old laptop that is short on disk space and wants to clear out what Claude Code has left on it. Before running a delete command, she pauses over one question: does it reach beyond this machine and remove things on Anthropic's side as well?

The command is `claude purge`, and its reach is local. Claude Code 2.1.311, released October 26, 2026, changed the command to say so itself: it states that it deletes data only on this computer, not anything stored by Anthropic.

```bash
claude purge
```

Running it on the old laptop affects that laptop's data. It leaves anything Anthropic stores untouched, and it does not clear her desktop machine, which is a different computer.